Who operates the OpenTelemetry collector decides how Claude Desktop on 3P (third-party deployments) should authenticate to it. If someone else runs it, use the `otlpHeadersHelper` script with a telemetry-only credential. If you run it yourself, the app can instead forward each user's bearer-token inference credential. Whoever receives that token could also make model requests as the user, which is why forwarding is limited to your own collector. Forwarding is the `inference-credential` value of `otlpAuthMode` ("Collector authentication", since 1.30096.1), whose other value is `none`.